**How to size submissions to the Claude Message Batches API**

A Message Batch is made up of batch requests, and the limits count those individual parts. One batch holding 40,000 batch requests adds 40,000 to the processing queue. Each stays there until the model has successfully processed it.

**Step 1: Find the tier's limits.** The Start tier allows 1,000 requests per minute (RPM) and 200,000 queued batch requests. Build allows 2,000 RPM and 300,000. Scale allows 4,000 RPM and 500,000. These limits belong to the Message Batches API and are shared across all models, so splitting work between models adds no queue room.

**Step 2: Split the work.** A single batch holds at most 100,000 batch requests on Start, Build, and Scale alike. A workload of 450,000 items therefore needs at least five batches.

**Step 3: Compare with the queue cap.** With an empty queue, a Scale organization can queue all 450,000 at once. A Build organization can queue three full batches and a Start organization two, submitting the rest as processing frees space.

**Step 4: Skip the warm-up.** Ramp limits, which restrict how fast token usage on a model can grow, don't cover the Message Batches API.

**Step 5: Ask for more when Scale is too small.** Higher limits fall under the Custom tier. Contact sales through the Rate limits page in the Claude Console. On Claude Models on Google Cloud (Anthropic managed) and Claude Platform on AWS, use **Request higher limits** on that page if it appears.